When a Zoom Video SDK session password needs to be supplied, the Zoom plugin's Linux session-join example passes it as the last item on the command line, after the session name, user name and JWT token. Leaving it off is allowed, since `main.cpp` falls back to an empty string:

```cpp
const char* sessionPassword = (argc >= 5) ? argv[4] : "";
```

In the example's testing commands the value `"password123"` fills this slot. The program that accepts this optional fourth argument is `ZoomVideoSDKBot`, from the partner-built Zoom plugin in Anthropic's knowledge-work-plugins repository.